**Request-headers mode and the sign-in prompt**

Request-headers mode lets Claude Desktop authenticate to a bootstrap server with configured headers. When `bootstrapHeaders` (a JSON object of headers) or `bootstrapHeadersHelper` (an executable that prints one) is set and `bootstrapOidc` is not, the app regards the headers as sufficient authentication. It fetches the configuration without prompting the user to sign in. If a user is signed in, that user's bearer token takes the place of any `Authorization` header in the configured set.